The Zoom plugin's webhooks subscriptions reference, in Anthropic's `knowledge-work-plugins` repository, includes a "Test endpoint" item in its webhook testing list, which reads: "Validate signature handling before going live". Signature handling is the check that the reference's Express example performs: it computes an HMAC-SHA256 value and compares it with the `x-zm-signature` header, answering 401 when they differ. The advice is to confirm that this works ahead of launch.